**The async tools tutorial client: what it prints**

The async tools tutorial client for Claude Managed Agents (beta, header `managed-agents-2026-04-01`) is a Python program that asks an agent to deploy a branch and then requests a release note while the deploy runs. When you run it, it prints the text of each `agent.message` event:

```python
case "agent.message":
    for block in event.content:
        if block.type == "text":
            print(block.text)
```

With the tutorial's agent on `claude-opus-5-6`, those messages usually hold the release note draft and the outcome of the deploy. Neither their wording nor their order is fixed between runs.